Claude Fable 5.1 supports every effort level: `low`, `medium`, `high`, `xhigh` and `max`. Begin with `high`, which is the default. The most capability-sensitive agentic and coding work justifies `xhigh` or `max`. Routine or latency-sensitive work can move to `medium` or `low` after evals confirm that quality holds. From `high` upward, give the request a large `max_tokens`, because that value is a hard limit on total output, thinking and response text together.